No step in the starting version of the made-up Tamberwick Home support desk asks before a write goes through, and the answer key of anthropics/single-agent-loop-kit lists this among the things an audit should find. The single-loop end state, `single_loop/`, handles it by sending each write, even the claims specialist's, through one write gate. Since an eval run has no customer present to ask, the eval lets every write pass that gate.